**AI Fluency for Scientists (beta)**

AI Fluency for Scientists is a course on Claude Academy, currently labeled beta. It is a structured program that teaches scientists how to approach their work in an AI-fluent way. The course contains 40 lessons and takes about 3 hours in total. Finishing it does not earn a completion badge.